A hematology fellow has attached a hemoglobin structure and a file of variant notes to a Claude chat but is unsure what to ask for beyond "analyze this."

The hemoglobin exercise in AI Fluency for Scientists, a beta Claude Academy course, supplies a prompt to send with both files:

```
Here are two very different datasets about human hemoglobin: its 3D structure, and notes on the known variants of its beta chain.

Bring them together. Read the note on each variant, group the variants by the effect it describes, and show them on a 3D structure that I can rotate and click. Then tell me what pattern appears that I couldn't see in either dataset alone.
```

It names concrete steps, asks for an interactive view, and ends by requesting the pattern that only the combined data reveals.